**An authorization server without Resource Indicators support**

Suppose an MCP client is talking to an authorization server that does not support RFC 8707, Resource Indicators for OAuth 2.0. The client's requests stay the same. It still names the target MCP server, because the 2026-07-28 Model Context Protocol authorization specification makes no exception for missing support and words the rule as a MUST. The parameter that may never be dropped for this reason is `resource`.